**Q: I write MCP servers in Go and a teammate uses C#. Are either of our languages going to get interceptor support, or is that an afterthought?**

Both languages are named targets. The charter of the Model Context Protocol (MCP) Interceptors Working Group, dated 2026-04-21, makes reference implementations in at least two Tier-1 SDKs a success criterion, and the two it names are Go and C#. Interceptors are a planned MCP primitive for validating or transforming context operations such as tool calls and resource reads. In that charter, the Go SDK reference implementation and the C# SDK reference implementation each had the status In Progress, with no target date filled in, so neither was marked complete. The underlying proposal, SEP-1763, was still a Draft at that point.